**How long can a marketplace validation take?**

Up to 120 seconds, for both `validate_repository` and `validate_archive` in the Plugins API for Claude Enterprise organizations. A client timeout of 120 seconds or less risks giving up while the validation is still running, so pick a value comfortably beyond that. If the validation itself runs out of time, the outcome arrives in the report: the field `manifest_error_code`, which is filled when nothing could be validated, holds `marketplace_validate_deadline_exceeded`.